**Won't Claude be lost if I hand it a blank context window halfway through a long task?**

That is less of a risk than you might expect. Claude's latest models are extremely effective at discovering state from the local filesystem. So when a context window is cleared, consider opening a brand new one in place of compaction, where the existing context is condensed so the session can carry on.

Treat it as a choice to weigh, since relying on filesystem discovery is preferable in some cases and is not a universal rule. If you go the fresh route, be prescriptive about how Claude should start. For example, tell it to review `progress.txt` (freeform notes), `tests.json` (test status) and the git logs.